"When do we pass the search results to the model?" asks a developer wiring up a gardening advice app that uses only `web_search` on the Claude API. She has a handler stubbed out and nothing ever reaches it.

`web_search` is a server tool, meaning Anthropic runs it. When a turn calls only server tools, a server-side loop runs the operation and feeds the output back to the model before the response reaches the application. By the time her app hears anything, Claude has normally read the results on frost dates and written its reply, so the handler can go.

One exception needs code. The loop can stop before it completes, most often because it pauses, which shows as `stop_reason: "pause_turn"`. She then re-sends the conversation, including the paused response, so the model continues.